Subagent self-review is the behavior of starting a subagent to check work the lead model has done. Anthropic saw Claude Fable 5.2 do this in an agentic coding product when it ran at higher effort levels such as `xhigh` and `max`. Effort is the setting that governs how much the model thinks and how many tool calls it makes. Claude Fable 5.1, given the same tasks, did not use subagents to review its own work.